**Test plan: the rejected credit token path in a Claude API research agent**

**Scope.** Our research agent calls the Claude API and uses server tools. When a request is refused, it falls back to another model, and one of its paths is a fallback credit retry, a retry that presents a credit token. This plan covers the case where the API rejects that token.

**Expected behavior.** A rejected token starts a sequence of simpler retries. The agent steps down through them, and no server tool runs twice along the way.

| Test | Setup | Pass condition |
|---|---|---|
| Step-down starts | The API rejects the credit token | The agent moves on to a simpler retry |
| Step-down continues | The first simpler retry also fails | The agent moves to the next simpler retry |
| No repeated tool run | A server tool ran before the token was rejected | That tool execution does not happen a second time |

**Why the third test carries the most weight.** Executing server tools again is the known pitfall of this recovery, and Claude Platform's step-down pattern is built to avoid it. An agent can pass the first two tests and return a good answer while still failing the third, so the test must count tool executions.

**Reference material.** Claude Platform publishes refusals and fallback examples, which show the handling in use with a sample and its result. "Recovering from a rejected fallback credit retry" is the one to compare against. The other three address retrying on another model, streaming with server-side fallback, and retrying refused batch requests. For the earlier stage, detecting a refused request and falling back to another model, the Claude cookbook has the guide "Classifier fallback and billing for Claude Fable 5".